**Decision Guide: Which Way to Install the Prior Auth Review Sample Skill**

**First question: does the skill match the job?** The Prior Auth Review sample skill for Claude was built with payer clinical reviewers in mind. It suits those who handle prior authorization requests, need a significantly shorter time to an initial recommendation, and do not want to write code from scratch.

**Second question: who is installing it, and where?** There are three routes.

*You own a Team or Enterprise organization in Claude.ai.* Add the skill at the organization level. With the skills and code execution switches on, open the organization's skills and plugins, select the add button at the top, and upload the skill zip file, which you have already reviewed and adjusted.

*You are an individual user of Claude.ai.* Add the skill yourself after reviewing and editing it. Open skills in Claude, select Add, pick the upload option, and select the skill zip file. When skills or Add cannot be found, search Settings for "Code execution" and confirm that it is on. Users on a Team or Enterprise plan take that problem to their team admin.

*You work in Claude Code.* Two commands install the skill, run in this order:

```
/plugin marketplace add anthropics/healthcare
/plugin install prior-auth-review@healthcare
```

The two Claude.ai routes both end with uploading a zip file, and they differ in where the upload starts: the organization's skills and plugins for an owner, and skills in Claude for an individual.